**With the Claude SDK tool runner, I still have to catch exceptions and build `is_error` results in every tool, correct?**

You don't. The tool runner, the beta SDK helper that runs the agentic loop for you (`client.beta.messages.tool_runner()` in Python), takes care of error wrapping, result formatting and conversation management internally. A tool function can raise an ordinary exception such as `ValueError`, with no `try`/`except` and no `tool_result` block built by you. In the Anthropic Python SDK:

```python
import json
from anthropic import beta_tool

@beta_tool
def create_calendar_event(
    title: str, start: str, end: str, attendees: list[str] | None = None
) -> str:
    """Create a calendar event with attendees."""
    if attendees and len(attendees) > 10:
        raise ValueError("Too many attendees (max 10)")
    return json.dumps({"event_id": "evt_123", "status": "created", "title": title})
```

The runner also maintains the message history, so you don't append to `messages` between turns.